A review of everything Claude can reach on GitHub through one Claude Tag Bundle can't rest on the Bundle's listed entries alone. Some of the access a Bundle holds is never displayed there, with personal account repositories as one case. The two lists that the Claude Tag API (a Claude Enterprise-only beta) reads, the write access list in `repositories` and the read-only list in `read_only_repositories`, therefore fall short of a full audit.